A technical writer named Tomás is drafting onboarding notes for colleagues who build Claude Code plugins. One of them asks which moments in Claude Code a plugin can react to automatically, and Tomás wants the exact names so that nobody has to guess at spelling.

Those moments are hook events. A hook is an event handler, configured in JSON, that runs automatically when a Claude Code event occurs. The plugin-structure skill, part of Anthropic's plugin-dev plugin in the `anthropics/claude-plugins-official` repository, lists nine available events:

- PreToolUse
- PostToolUse
- Stop
- SubagentStop
- SessionStart
- SessionEnd
- UserPromptSubmit
- PreCompact
- Notification

Tomás copies the nine names with their capitalization intact. He adds that the skill's example configuration uses the event name, PreToolUse in that case, as the JSON key that holds the handlers.